An architecture studio already uses Claude in Word and Excel through Claude accounts, and the partners now want help with their email and meeting schedules too. Tomasz, the IT contractor, needs to know which extra addresses to open. The fit is Claude for Outlook, one of the Claude for M365 add-ins, and it adds two domains to this Anthropic API (1P) setup.

The first is `login.microsoftonline.com`, for Microsoft Entra ID sign-in via Nested App Auth. In 1P it is required only for Outlook, to obtain the Graph token. The second is `graph.microsoft.com`, the Microsoft Graph mailbox and calendar API.

Third-party (3P) deployments, which send inference to a gateway, Amazon Bedrock, Vertex AI, or Microsoft Foundry, differ: `login.microsoftonline.com` is always required there, because it reads admin config and issues tokens. Outlook needs `graph.microsoft.com` in both configurations.